The patent clause (section 3) of the k12-teacher-skills Individual Contributor License Agreement v2.2 contains a termination rule. It applies if any entity institutes patent litigation against the Contributor or any other entity, including a cross-claim or counterclaim in a lawsuit, alleging that the Contribution or the Work contributed to constitutes direct or contributory patent infringement. The Work means products Anthropic owns or manages. Any patent licenses granted to that entity under the agreement for that Contribution or Work then terminate as of the date the litigation is filed.